While testing a gym chain's iPhone app, a QA tester taps a link inside Zoom Virtual Agent that should open in a new window, and she wonders whether anyone on the team decided how the app handles such links. The Virtual Agent 5-Minute Runbook in the Zoom plugin (partner-built folder of Anthropic's anthropics/knowledge-work-plugins repository) lists this as a check in its native bridge step for Android and iOS.

The instruction reads: "Verify URL policy (`target="_blank"`, `window.open`) is implemented." The URL policy is the app's handling of those two cases, links marked `target="_blank"` and calls to `window.open`. She asks the developers to confirm that both are covered, on Android as well as iOS. The check matters further because the same runbook prefers DOM links or `window.open` over the legacy `openURL` command path.